A freelance developer maintains three Python apps for different clients, each locked to an older Anthropic Python SDK. He wants to move them to newer Claude models and needs to know which release first listed each model.

The additions came in this order:

| Model ID | SDK version | Date |
|---|---|---|
| `claude-opus-5-5` | 1.8.0 | 2026-09-22 |
| `claude-sonnet-5-5` | 1.9.0 | 2026-09-28 |
| `claude-haiku-5-5` | 1.12.0 | 2026-10-07 |

Two of those releases brought tool features alongside the model. Version 1.8.0 also added inline tool definitions and MCP (Model Context Protocol) tool-list pinning, in an entry marked beta. Version 1.12.0 also added typed tool calls for the computer and browser toolsets.

To keep one SDK version across all three apps, he can choose 1.12.0 or later, since it came after all three model additions.